A one-line command gave a moving company's developer a self-signed certificate in seconds. She hopes it can act as the signer for Claude's route to the truck-booking tools, but the printed details show that its extension list is nearly empty.

Being self-signed is not enough for an MCP tunnel in Claude Enterprise. A certificate authority (CA) certificate that she provides needs three extensions:

- `BasicConstraints` set to `CA:TRUE` and marked critical
- `KeyUsage` that includes `keyCertSign`
- `SubjectKeyIdentifier`, which must be present

She regenerates the certificate with all three and confirms that the critical marking appears on `BasicConstraints`, since `CA:TRUE` without it falls short. She verifies the extensions herself because an upload that succeeds doesn't prove the CA meets every requirement, and she also checks any server certificate that she issues from it.